Developers and business users are the two groups that one Claude marketplace plugin for coding agents says it is meant to serve. For both, the stated aim is that Dataverse, the data platform behind Dynamics 365 and Power Platform, should be accessible, secure, and easy to operate. The aim is expressed in the listing for the Microsoft Dataverse plugin and is the listing's own description of its purpose.